**What `workflow_run_id` connects**

`workflow_run_id` (a `wrun_…` value) links Claude Managed Agents (beta) events to a workflow run, the execution of a multi-agent program the agent wrote. Every `workflow_run.*` event includes it, and a thread is part of the run if its `session.thread_created` event had it. Java calls it `workflowRunId`, PHP `workflowRunID`, and C# and Go `WorkflowRunID`. It is `null` only on a `workflow_run.error` when no run was created, which appears as `None` in Python and Rust, `nil` in Ruby, `Optional.empty()` in Java, and `""` in Go.